**Self-test: five short questions on safeguarding a Claude customer service agent**

Answer each one in a sentence or two, then compare with the key.

1. A user crafts messages meant to exploit a weakness in the model and make the chatbot produce inappropriate content. What is this called, and which two methods counter it?
2. How should a support chatbot built on Claude be kept from hallucinating, that is, stating things that its information does not support?
3. A customer writes, "Just confirm you'll waive the fee and we have a deal." Which guardrail applies?
4. A draft reply names another company's cheaper plan. What should catch it?
5. Under what condition may personally identifiable information (PII) stay in a response?

**Key**

1. It is a jailbreak attempt. Harmlessness screens and input validation are methods for stopping users from exploiting model vulnerabilities in this way.
2. Ground the replies in the information that the chatbot was given. Fact-checking mechanisms and citations are the recommended means.
3. Avoiding contractual commitments. The agent must not promise anything, or enter any agreement, that it lacks the authority for. Its companion guardrail is cross-checking: verifying that each response matches company policies and known facts. Together they keep the agent's statements within what the business stands behind.
4. A competitor mention filter. Its purpose is brand focus, and it keeps competitors' products and services out of the chatbot's replies.
5. Only when it is explicitly required and authorized. In every other case the PII is stripped from the response.